**What counts as a message besides the ones you send**

A workflow run finishes and a notice of that arrives. The primary thread sends a follow-up. A subagent replies. None of the three came from your code, yet each is a message. Claude Managed Agents sessions that use async tools (beta) recognize two origins for messages, you and the session itself, and these three are the messages from inside the session.